**Total beginner with Anthropic's Python SDK here. I know the ID of one plugin in our Claude Enterprise organization and just want to print its name. What's the smallest script?**

Create a client, pass the ID to `retrieve`, and read fields from the object that comes back:

```python
client = anthropic.Anthropic()

plugin = client.organization.plugins.retrieve("plugin_01Hq3vX8kZcN2mB7pR4tY9wL")

print(f"id: {plugin.id}")
print(f"name: {plugin.name}")
```

This calls the Plugins API endpoint `GET /v1/organizations/plugins/{plugin_id}`, which returns exactly one plugin. Replace the sample ID with your own. The client must authenticate with an Enterprise Admin API key that has the `read:plugins` scope. The Plugins API works only for Claude Enterprise organizations, and it is unavailable if the organization has HIPAA readiness enabled.